Company research is the stated purpose of one plugin in the Claude marketplace on claude.com, whose description presents it as financial data and AI infrastructure for that kind of work. The material that it covers, according to the listing, is what public companies say and publish. That plugin is Quartr, and its marketplace page offers an option labeled "Add to Claude".